`talent-scan`, a command in the chief of staff agent example of Anthropic's `anthropics/claude-cookbooks` repository, delegates its work to the recruiter subagent. The delegation is the first line of the command's prompt body:

```
Use the recruiter subagent to perform a talent market scan for: $ARGUMENTS
```

In that line, `$ARGUMENTS` is a placeholder, and it stands for the subject of the scan, meaning whatever the talent market is to be scanned for.